**Q: After the estate brief is written, does Claude talk me through the table and flags in chat?**

No. The estate-and-tax-brief skill in Anthropic's Claude for Financial Advisors plugin follows what it calls the Summary-First Convention. The chat reply that comes after the markdown file opens with the same Executive Summary that opens the brief, using the same sentences rather than a second summary written for chat, and then moves to its close. The comparison table of plan versus accounts and the prioritized flags stay in the file, because the skill tells Claude not to walk the advisor through what they can read for themselves.